Budget season has a records manager looking at what her document-processing agent consumes each month. She would switch models only if output quality held steady while usage fell.

Box, an Intelligent Content Management platform, reported a figure on this point. In Box's evaluations, Claude Opus 5.5 used a third of the tokens that Claude Opus 5 did to achieve the same level of quality. Box judges quality by grading agent deliverables on expert-built test cases against rubrics of weighted criteria, and it records tokens, cost, time to finish and tools called on the same run. The result is Box's own and appears in Anthropic's article "How to evaluate new models: four best practices from six teams." She can check her workload the same way, logging token counts next to quality scores for both models.